Two people were enough to ship the first production software for a product that finds and fixes usability problems in customer applications. The pair were Pendo's CEO and Zain Lakhani, the company's Chief AI Officer, and the tool they used was the Agent SDK. Lakhani gave this account when Anthropic asked him how the product went from idea to product. The software they started together is Novus, which Pendo runs on Claude Managed Agents.